When Anthropic has verified the identity of a plugin's developer, the Claude marketplace marks that plugin with the developer tier called Verified. One plugin with this tier appears in the Engineering category and also in the APIs category, and it is used for discovering APIs through Postman Orbit. That listing is Orbit by Postman API and MCP Server.